**Refreshing the SDK's copy of httpx-aiohttp**

A maintainer who needs to refresh the httpx-aiohttp code bundled in the Anthropic SDK for Python starts by copying the files again from upstream. Next come the documented modifications: each one is applied again if upstream does not yet have it. Edits beyond those must be written down under Modifications. These instructions, and the Modifications list itself, are in the vendored directory's NOTICE.md.